Double URL-encoding is required for any Zoom meeting UUID that starts with `/` when it is placed in the path of the meeting summary endpoint, `GET /v2/meetings/{meetingUUID}/meeting_summary`. The example in the Zoom plugin's AI Companion Integration guide applies `encodeURIComponent` twice in that case and once for every other UUID:

```javascript
const encodedUUID = meetingUUID.startsWith('/') 
  ? encodeURIComponent(encodeURIComponent(meetingUUID))
  : encodeURIComponent(meetingUUID);
```